**Which conflict errors should my Claude Workspace update script expect?**

Three codes come with HTTP 409 on the Claude API's beta Update Workspace endpoint, POST `/v1/organizations/workspaces/{workspace_id}`:

- `external_key_changed`
- `storage_changed_concurrently`
- `workspace_changed_concurrently`

Each one appears in `error.details.error_code` in the response body. With `storage_changed_concurrently`, another request changed the storage setting while yours was running, so yours left it alone. With `workspace_changed_concurrently`, another request changed the Workspace, so yours left the setting named in `field` alone, and `message` says which other changes are in place. For those two codes, read the Workspace and resend the request if you still want the change. The endpoint can also return the API's general HTTP errors.